`runner.AllStreaming(ctx)` iterates a streaming tool runner in Claude's Go SDK, yielding a stream of events for one API call on each outer pass. The runner, which is in beta, is created with `client.Beta.Messages.NewToolRunnerStreaming`, taking the tools and an `anthropic.BetaToolRunnerParams` value. Both the outer and inner `range` loops return an error that must be checked.

```go
runner := client.Beta.Messages.NewToolRunnerStreaming(
	[]anthropic.BetaTool{calculateSum},
	anthropic.BetaToolRunnerParams{
		BetaMessageNewParams: anthropic.BetaMessageNewParams{
			Model:     anthropic.ModelClaudeOpus5_6,
			MaxTokens: 1024,
			Messages: []anthropic.BetaMessageParam{
				anthropic.NewBetaUserMessage(anthropic.NewBetaTextBlock("Add 64 and 19.")),
			},
		},
	},
)

for events, err := range runner.AllStreaming(ctx) {
	if err != nil {
		log.Fatal(err)
	}
	for event, err := range events {
		if err != nil {
			log.Fatal(err)
		}
		fmt.Println(event)
	}
}
```